Managed Agents has preserved thinking listed as available on three platforms: the Claude API, Claude Models on Google Cloud (Anthropic managed), and Claude Platform on AWS. Preserved thinking determines which thinking blocks from earlier turns a supported Claude model can use. Both Amazon Bedrock offerings, Claude Models on Google Cloud (Google managed), and both Microsoft Foundry hostings list the feature for the Messages API only.